Grammar caching survives dynamic tool loading on Claude 5.5 and earlier models in the Claude API. The grammar for strict mode is built from every tool in the list, including tools that are deferred until tool search discovers them. Which tools are deferred makes no difference to that build, because on these models grammar construction and `defer_loading` act independently of each other.